`git worktree lock` is the protection Claude Code places on worktrees it creates. A git worktree is a separate working directory with its own files and branch. When Claude Code makes one for an agent, it takes the lock so that concurrent cleanup can't remove the directory during the agent's first run, meaning before any resume. A worktree that Claude Code created for a backgrounded session carries the same lock for as long as that session runs. While the lock holds, Claude Code's periodic cleanup sweep keeps the worktree and `git worktree remove` refuses to delete it.